Which credential authenticates the request if a Python developer sets both `credentials` and `token_provider` on the `AnthropicGoogleCloud` client for Claude Models on Google Cloud (Anthropic managed)? The token provider, a function that returns an access token, is checked first, so it wins over the Google credentials object. Remove the provider and the object takes over. Remove both and the client reaches the last item in its order, Google's Application Default Credentials (ADC).